**Troubleshooting: blocked in Claude on a Team or seat-based Enterprise plan**

These entries concern usage credits, the paid usage that lets members continue in Claude, Claude Cowork and Claude Code once a seat's included limit is used up.

**Symptom: I was working on usage credits and now I cannot send anything.**
You have probably hit a spend limit. Reaching the individual limit set for you pauses your usage credits automatically until the end of the month, and you must wait for your usage limits to reset before using Claude again. After exceeding a set spend limit, Claude, Cowork and Claude Code stay unavailable until the next billing period, or until your limits are adjusted.

**Symptom: I reached my seat's limit and could not continue at all.**
Your organization may have usage credits switched off. Owners and Primary Owners can disable them entirely, which leaves members waiting for the reset of their usage limits.

**Symptom: I see a "Request usage credits" link.**
Members of seat-based Enterprise plans get this link on hitting their included usage limit. Clicking it asks your organization's Admins either to move you to a Premium seat, if you currently hold a Standard seat, or to enable usage credits on your account. The text changes to "Request sent to admin" to confirm the submission.

**Symptom: my spend ended slightly above the limit.**
A small overage is possible. The limit check happens before a request or message is allowed, while token consumption is calculated after processing. The final permitted request can therefore carry you past the limit, and every request after it is blocked.